**Observing the agent without steering it**

Some hook callbacks in the Claude Agent SDK only pass information along, for example to an external chat service, and leave the agent's work unchanged. Such a callback ends by returning `{}`, an empty object with no decision in it. Callbacks registered for the `Notification` event are of this kind, since that event's hooks cannot alter what the agent does. A Python version looks like this:

```python
async def notification_handler(input_data, tool_use_id, context):
    print(input_data.get("message", ""))
    return {}
```